`/ship` and `/steward` can't start from a queued message in Claude Code. `/ship` opens a pull request, and `/steward` starts Claude's ongoing work on one that is already open. Sent as a queued message, they print `/ship can't start from a queued message` or `/steward can't start from a queued message`. Wait until Claude has finished, then run the command again.